The investment-proposal skill in Anthropic's anthropics/financial-services repository ends each proposal with a one-page part titled "Getting Started". It covers the account opening process, the asset transfer timeline, a transition plan if the client is moving from another advisor, what to expect in the first 90 days, and the required documents and next steps. Among its important notes, the skill says the transition plan matters because clients fear the disruption of switching advisors.